**When I authorize QuickDesign in claude.ai, it just hands over the same token my QuickDesign CLI uses, doesn't it?**

No. Tokens issued through QuickDesign's MCP OAuth flow, the login and consent process that connects claude.ai to `https://app.quickdesign.io/api/mcp`, carry their own audience scope:

```
aud: 'mcp'
```

The QuickDesign skill's documentation says this scope makes them distinct from your regular CLI and web JWTs, the tokens used for those other ways of accessing QuickDesign. The separation concerns the tokens and not the account. The skill describes the CLI path and the MCP path as reaching the same backend with the same identity and the same credit pool, and a user can connect both.